**Code review: is a hand-passed beta value redundant?**

*A colleague's C# script passes `efs-2026-10-01` on the workspace call but not on the bucket registration call. It looks inconsistent. Should I ask for a fix?*

Your colleague has it right. In Enterprise Frontier Safeguards (EFS, beta) customer-owned storage, the Anthropic C# SDK treats two groups of Admin API requests differently. Requests on an External Storage, which is Anthropic's record of your bucket, get `anthropic-beta: efs-2026-10-01` from the SDK automatically. Workspace requests that set `inference_data_privacy`, meaning attach and detach, don't get it, so the script has to pass `efs-2026-10-01` to the SDK itself. The other Anthropic SDKs split requests the same way, and so does the `ant` CLI, where the value goes in a flag:

```bash
--beta efs-2026-10-01
```